Users who want to see each planned change before it lands in their Google Doc, Sheet, or Slides deck can keep the default, in which Claude gives a plain-language description and holds until they press "Allow." That setting is "Ask before edits." Those who prefer fewer interruptions can let routine content changes go through by choosing "Accept all edits," though links, external images, web addresses, and file access still trigger an approval request. Both options sit in the mode selector at the foot of the Claude for Google Workspace beta sidebar.